Photos, reviews, review ratings, availability, pricing, hotel details and nearby points of interest are all things a traveler may want to check about a hotel. Before checking them, the traveler may also need a search for hotels in a given area. Both the area search and the retrieval of those seven kinds of information are functions of the Tripadvisor plugin in the Claude marketplace.